A `400` error is the Claude API's response to a user profile ID (the `uprof_` value for an end customer) that is malformed or unrecognized. A request with no ID is treated differently: it just isn't attributed to any end customer. The rejection makes a useful probe. Through each code path, send one request with a bad ID and repeat it with a real one. A `400` followed by a success means the API reads the ID on that path, and a success on the bad ID means it doesn't. In the Python SDK:

```python
client = anthropic.Anthropic()

client.messages.create(
    model="claude-opus-5-6",
    max_tokens=1024,
    messages=[{"role": "user", "content": "Hello, Claude"}],
    user_profile_id="not-a-profile",
)
```